To sign a token that lets an app use the Zoom Meeting SDK, a Node.js server builds six payload fields: the SDK Client ID as `sdkKey`, the meeting number as `mn`, a `role`, an `iat` backdated by 30 seconds, an `exp` 2 hours later than `iat`, and a `tokenExp` matching `exp`. The Zoom plugin's example in Anthropic's knowledge-work-plugins repository then passes the stringified header and payload, plus the SDK Client Secret, to `KJUR.jws.JWS.sign` from the `jsrsasign` library.

```javascript
const KJUR = require('jsrsasign');
const header = { alg: 'HS256', typ: 'JWT' };

KJUR.jws.JWS.sign('HS256',
  JSON.stringify(header),
  JSON.stringify(payload),
  sdkSecret              // Your SDK Client Secret
);
```